`AbortSignal` is the SDK-provided signal that long-running MCP tools should check in order to honor cancellation. The `build-mcp-server` skill's server-capabilities reference tests it on every pass of a TypeScript loop and throws once it is aborted:

```typescript
async (args, extra) => {
  for (const item of items) {
    if (extra.signal.aborted) throw new Error("Cancelled");
    await process(item);
  }
}
```

Python's fastmcp works differently. It handles cancellation via asyncio cancellation, so no explicit check is needed if the handler is properly async.